**`api.anthropic.com` as a path for data leaving a sandbox**

`api.anthropic.com`, the Claude API host, can carry data out of a self-hosted Claude Managed Agents (beta) sandbox. Code running in the sandbox can bring a Developer API key of its own and call the API with it. From there it can use features that contact other servers, the MCP connector being one. The `cma-sandboxes` Helm chart for Kubernetes doesn't stop this, because it controls the hosts a sandbox can reach and has no say over the content sent to them.